**`client.Beta.Vaults.Delete` and `client.Beta.Vaults.Archive` (Anthropic Go SDK)**

`Delete` and `Archive` both exist on the beta `client.Beta.Vaults` service, and they differ in endpoint and return type. `Delete` sends DELETE /v1/vaults/{vault_id} and returns `*anthropic.BetaManagedAgentsDeletedVault`. `Archive` sends POST /v1/vaults/{vault_id}/archive and returns `*anthropic.BetaManagedAgentsVault`. Each takes a context, a `vaultID` string and its own params struct in the Anthropic Go SDK.

```go
// deleteBody:  anthropic.BetaVaultDeleteParams
// archiveBody: anthropic.BetaVaultArchiveParams
deleted, err := client.Beta.Vaults.Delete(ctx, vaultID, deleteBody)
archived, err := client.Beta.Vaults.Archive(ctx, vaultID, archiveBody)
```